**Only 20 requesters came back for a popular connector. Do I send `page=2` for the rest?**

The `page` parameter takes an opaque cursor, so a page number is the wrong input. The Claude API's List Connector Request Requesters response has a top-level `next_page` value (a string or null); pass that string as `page` in the following request:

```bash
curl "https://api.anthropic.com/v1/organizations/connector_requests/$DIRECTORY_CONNECTOR_ID/requesters?page=$NEXT_PAGE" \
    -H 'anthropic-version: 2026-10-21' \
    -H 'anthropic-beta: ce-connectors-2026-09-16' \
    -H "Authorization: Bearer $ANTHROPIC_API_KEY"
```

You saw 20 entries because `limit` defaults to 20; it accepts values from 1 to 100. The endpoint is in beta and available to Claude Enterprise organizations only, not to Claude Platform (Claude Console) organizations or those with HIPAA readiness enabled.